# How to try a new system prompt and inspect the run (Managed Agents, PHP SDK)

You have changed your mind about an agent's instructions and want to see the effect. With Claude Managed Agents in PHP, the steps are to update the agent, confirm the version history, start a session on the new version and open its trace. An agent is the stored, versioned configuration, and a session is a run that references it. The calls are in the `beta` namespace, and `$agent` and `$environment` already exist.

**Step 1: update.** Give `update` the ID, the agent's version and the field to change.

```php
$updatedAgent = $client->beta->agents->update(
    $agent->id,
    version: $agent->version,
    system: 'You are a helpful coding agent. Always write tests.',
);
```

The number assigned to the new version is `$updatedAgent->version`; `$agent->version` still holds the old one.

**Step 2: check the history.** Each listed item has a `version` and an `updatedAt` date-time.

```php
foreach ($client->beta->agents->versions->list($agent->id)->pagingEachItem() as $version) {
    echo "Version {$version->version}: {$version->updatedAt->format(DateTimeInterface::ATOM)}\n";
}
```

**Step 3: start a session.** The `agent` argument names the agent by ID and version, and `environmentID` names the environment.

```php
$session = $client->beta->sessions->create(
    agent: ['type' => 'agent', 'id' => $agent->id, 'version' => $updatedAgent->version],
    environmentID: $environment->id,
    asyncTools: ['type' => 'enabled'],
    title: 'Prompt trial',
);
```

**Step 4: print the trace link.** Build it from `$session->id`.

```php
echo "Trace: https://platform.claude.com/workspaces/default/agents/sessions/{$session->id}\n";
```

When the API key is outside the Default workspace, swap `default` in that URL for the workspace ID.